A systems administrator is asked how company agents will reach internal tools, reports and chat, and what will start the ones that must run every night. ABC Legal's answer for its Claude Managed Agents appears in Anthropic's August 17, 2026 customer story about the legal document delivery company.

Connections go through MCP wiring, which links agents to tools, and through credential vaults. The agents connect to ABC Legal's own platform, which has over 100 tools available, to Metabase for reporting, to Slack for human-in-the-loop interaction, and to Atlassian for project management.

Timing is handled with scheduled deployments. ABC Legal's recurring agents run on cron schedules through Bitbucket Pipelines, a system that already handles repo access, secrets and billing. Both the connections and the scheduling were among the capabilities that proved especially important at scale.